Shopify and TikTok are among the integrations in Claude for Small Business, and each is described in a partner statement in Anthropic's announcement of the new workflows and integrations. The Shopify statement says merchants can see live sales and inventory, get a reorder drafted before a bestseller sells out, and turn the product catalog into next week's campaign. According to the TikTok statement, its business tools let an owner go from an idea to a live TikTok campaign in one conversation and understand what the campaign returned.